**I've installed Claude Code on my Mac with the curl one-liner plenty of times. In Windows PowerShell the same line dies with `A parameter cannot be found that matches parameter name 'fsSL'`. Curl is curl, so why would it reject a standard flag?**

In Windows PowerShell, typing `curl` doesn't get you the tool you use on your Mac. The name is an alias there for `Invoke-WebRequest`, which doesn't accept `-fsSL`, so the command stops with that parameter error. The `curl -fsSL ... | bash` form is Claude Code's installer for macOS and Linux.

Windows PowerShell has a dedicated Claude Code installer, so run this in place of the curl line:

```powershell
irm https://claude.ai/install.ps1 | iex
```